**`claudeAiImport.exportEnabled`**

`claudeAiImport.exportEnabled` produced fuller exports in third-party deployments from Claude Desktop v4.23118.0 (2026-11-05). An export also held attached files, projects and their files, memory, scheduled tasks, saved skills, uploaded plugins, some preferences and local MCP servers. Any passwords or API keys inside those items were included. Sign-ins and the MCP servers' variable values were left out.